**Three cases for EFS status handling**

Code that branches on a customer's overall Enterprise Frontier Safeguards (EFS) status has three cases to cover: `pending`, `active`, and `rejected`. The value `inactive` is not among them, since it belongs to the individual EFS features, each of which has a separate status. On Claude Platform, the three overall values appear in the `status` field of the `programs.efs` object on the customer's user profile, written as `programs.efs.status`.